A sales user who needs a pipeline forecast, wants to qualify leads or has to move a HubSpot deal to a new stage can do that work through Claude. The claim that these tasks take only seconds comes from a Claude marketplace listing at claude.com/marketplace/plugins/hubspot, and the product it describes is the HubSpot integration for Claude.